An organization that reaches Vertex AI through Private Service Connect gives Claude Desktop on 3P that endpoint in the string key `inferenceVertexBaseUrl` (since 1.2581.0). How the value arrives matters. If a bootstrap server supplies a URL whose origin differs from that of `bootstrapUrl`, Claude Desktop discards it, unless `bootstrapOidc` is set. A bootstrap-supplied value also falls under the consent-required rule, so by default the user may need to approve it. An endpoint set through an MDM profile, the local configuration file or the Enterprise Admin Console faces neither the origin check nor the approval step.